Portal playback of Zoom Video SDK recordings can be lost for good while the files themselves still sit untouched in Amazon S3. Two actions cause this by permanently erasing the metadata shown on the Recordings page: switching the Bring Your Own Storage (BYOS) toggle off, and deleting a storage location. Adding that same location back later does not bring playback back in the portal. This warning comes from the BYOS guide of the partner-built Zoom plugin for Claude, in Anthropic's knowledge-work-plugins repository.